At a two-person startup, Dana handles both the code and the customer emails. She has three jobs in mind: see which problems keep coming up, get the full story on one particular customer, and put a chat box in the product. She wonders whether one tool for Claude Code covers all three. The Intercom plugin for Claude Code provides three core skills, one matching each job. Intercom Analysis retrieves conversations, identifies recurring themes and produces pattern reports with prioritized recommendations. Customer 360 builds a full customer profile in a single view. Install Messenger generates backend and frontend code that adds the Intercom chat widget to an app. Dana triggers the first by asking a question about her support data, and the other two with the commands `/intercom:customer-360` and `/intercom:install-messenger`.